`list_tabs` is the browser toolset action in the Claude beta Messages API that lists all open tabs. For each tab it gives three things: the tab_id, the title and the URL. Its input type is `BetaBrowserListTabsInput`. Other browser actions, such as `left_click_drag` and `left_mouse_down`, accept an optional `tab_id` that names the tab they should act on.